An escape-room company scripts sample hint conversations to show Claude Opus 5.6 how a game master talks. Some samples contain director's notes copied from the live system with their single-turn flag intact, and the notes have no effect.

That flag, `clear_at: "next_user_message"`, makes a system message turn-scoped (Messages API beta `mid-conversation-system-clear-at-2026-08-21`). In hand-built history such as few-shot examples or another system's transcript, a note followed by an assistant turn and then a user message is already cleared, so it never renders.

Each note needs a decision. If Claude should read it, `clear_at` is omitted and it renders on every request:

```json
{ "role": "system", "content": "Never reveal the lock code outright." }
```

If Claude should not read it, the note is left out of the sample.

Live sessions are different. When a conversation is resent with the thinking blocks Claude returned, every message stays exactly as it was, including `clear_at`.